**Stopping in place of running a server tool or MCP tool**

A developer may expect a server tool or an MCP tool to execute and find that the Claude API response halted with the stop reason `schema_enforcement_failed`. With strict tool use (`strict: true` on a tool definition), this can follow a call that broke its schema or named a client tool the request didn't contain. Drop that response without running any call in it. The requests where this substitution can happen are the ones that Inference hooks govern.